**Q: I block some built-in tools through our bootstrap server. Do those blocks hold when Claude Desktop starts and hasn't fetched its config yet?**

They can. Claude Desktop keeps a small record from the last response it applied from your bootstrap server, the endpoint that returns each user's configuration. That record can hold the tools and rules that `disabledBuiltinTools` blocks. The app uses the saved list only if the device's own configuration doesn't set `disabledBuiltinTools`.

Two related items can also be saved: `skipWebFetchPreflight` set to `true`, and some restrictions from a response that is waiting for a restart. The saved settings apply at launch until the app applies a new response. Because signing out deletes the record, put a block in the device's own configuration too if it must apply before a response arrives.